A backend developer at a design agency has got halfway. Kofi's application can already see which tools an outside server offers, but he doesn't know how to make one of them actually run or how the output gets back to him.

In the Model Context Protocol (MCP), running a tool uses the `CallToolRequest` and `CallToolResult` pair. The MCP client, which is the bridge inside his application server, sends a `CallToolRequest` that tells the MCP server to run a specific tool with given arguments. The MCP server does the work and returns the execution results in a `CallToolResult`. In practice, Kofi's code asks the MCP client to run the chosen tool with the arguments, and the client sends the request and passes the result back. This pair is separate from `ListToolsRequest` and `ListToolsResult`, which cover discovering what tools exist.